# Which REVIEW.md will Code Review use for my pull request?

`REVIEW.md` holds a repository's review-only instructions for Claude Code's Code Review service. A repository can have a root file, files that the root file includes with `@` lines, and extra `REVIEW.md` files in subdirectories. To predict what a given review reads, look at the pull request's base branch (the branch it targets) and at the default branch, then work through these questions.

**Does the pull request target a non-default branch that a ruleset protects?**
If so, the copy on that base branch is the one used. The review gets the root file, its included files, and most subdirectory files, all from that branch.

**Is the default branch protected?**
If it is, and the pull request targets either the default branch or a branch without ruleset protection, the review uses the default branch's copy. It again covers the root file, the included files, and most subdirectory files.

**Is the default branch unprotected, with no protection on the base branch either?**
When the base branch has neither a classic branch protection rule nor a ruleset, Code Review still goes to the default branch, but it reads the root file alone. Subdirectory files aren't read, and included files aren't pulled in.

**Are the protection settings impossible for Code Review to confirm?**
Then no copy is read and no `REVIEW.md` file applies. One setup that falls here is an unprotected default branch combined with a base branch that has a classic rule and nothing more.

"Most subdirectory files" has an exception behind it: a `REVIEW.md` in or below a directory with a name such as `test`, `fixtures`, or `snapshots` is skipped.